Claude Desktop's **SSH sign-in helper** is a program that shows the OpenSSH client's prompts for SSH remote sessions. Two error cards concern it. "This computer won't start Claude's SSH sign-in helper" means that the operating system blocked it. "Claude's SSH sign-in helper isn't working on this computer" means that it is missing or doesn't work. In both cases, sign-ins that need a password, a one-time code, or a key passphrase fail, and the app can't reconnect by itself with a saved password.